Lucía builds the settings screen for a municipal library's catalogue assistant. Staff should be able to choose which Claude answers patrons, and she wonders whether a fixed dropdown is enough or a free-text box is also valid.

In the Claude Messages API, the `Model` type names the model that will complete the prompt. Its listed values include `"claude-opus-5-6"`, `"claude-sonnet-5-6"` and `"claude-fable-5-2"`, plus 18 more, and the type also allows a plain string:

```
Model = "claude-opus-5-6" or "claude-sonnet-5-6" or "claude-fable-5-2" or 18 more or string
```

Since the type is not closed to its listed values, Lucía can offer known identifiers in the dropdown and still store the setting as a string. Anthropic's models overview at https://docs.anthropic.com/en/docs/models-overview gives additional details and options.